**Hearing when a long task in another session is done**

Suppose a migration is running in a second Claude Code session on your computer and you would prefer not to keep checking it. Claude can ask that session to report back one time: at the moment it completes a turn and has nothing left in its queue, or when it exits. This works only for sessions on the same machine, and the asking session and the watched session each need v2.1.236 or later. In Claude Code's cross-session messaging, this one-time report is the idle notice.